A systems administrator must tell her security team where the scripts that Claude writes actually execute on staff laptops. Her first draft says "everything runs in a virtual machine," and a developer objects that his builds clearly run on the laptop itself.

Both are partly right, because the answer depends on the mode of Claude Desktop. In Cowork (longer tasks with a workspace folder), and for the file-analysis steps in Chat, the application runs shell commands and model-written code inside a dedicated local virtual machine. In Claude for Government, this sandbox is always the execution path for the code and shell commands that Claude runs in Chat and Cowork.

Code sessions, which are for software development, are the exception. They run on the workstation itself rather than in the virtual machine. Her corrected draft lists Chat and Cowork under the virtual machine and Code under the workstation.